An engineering manager notices that her team hands tasks to an AI assistant with almost no preparation. She asks whether time spent letting it learn a system beforehand pays off, or whether it only delays the real work.

The Code w/ Claude 2026 session "Era Online: Resurrecting a 1999 MMORPG with Claude Code" takes a position on this. Its description states the theme as "How front-loading context-building makes Claude dramatically more effective downstream." Front-loading context-building means doing the work of understanding a system at the start, before the main task. The session's example is Era Online, a 1999 Visual Basic 6 online role-playing game revived by one person plus Claude. Claude explored the original game and built its own tools before porting it to a modern stack. For the manager, the session's claim is that this early investment improves Claude's later work.